`drive.py` in the `verify` skill of Anthropic's claude-quickstarts computer-use-demo leaves three kinds of files in its output directory. `chat.txt` holds the rendered conversation, including `Tool Use: <name>` lines and any error box with its traceback. Each `exchange-NN.txt` file covers one API round trip. Full-page screenshots include `02-chat.png` and `04-http-logs-expanded.png`. The skill says to check `tools`, `anthropic-beta` and the `tool_use` / `tool_result` blocks in the exchange files rather than trusting the chat rendering.